A general manager has two awkward inquiries on his desk. One was scored before the customer answered everything. The other asks for something the plant cannot make as drawn.

Claude for Manufacturing's quote-build skill reads a flag on the intake form for each. Where `recommendation_provisional` is true, answers were still outstanding when the inquiry was scored. Claude quotes if the estimator says to, and carries the outstanding questions onto the assumptions list, because, as the skill puts it, they are precisely what the price rests on.

Where `hard_disqualifier_stopped` is true, the plant cannot build the job as specified. Claude quotes only on an explicit override, and puts the disqualifying constraint on the exclusions list.

So the first inquiry needs the estimator's go-ahead and shows its open questions as assumptions, while the second needs an explicit override and shows its constraint as an exclusion.